**Choosing between a link, organization access, and an email invitation for a Claude artifact**

Artifacts in Claude start private. The right way to share one depends on who the audience is and what they need to do.

**Use "Anyone with the link" for a wide audience that mainly looks.** Most artifacts shared this way open without a Claude account or sign-in. Docs and sheets require sign-in and are view-only, and some other artifacts reveal part or all of their content only after sign-in. Visitors from outside your organization, or those not signed in, get a reduced version: parts that rely on connected apps or Claude don't work, and comments can be neither read nor added. If the artifact saves information, outsiders can read it after signing in but can't change it, and signed-out visitors can't see it. On Pro, Max, and Ultra plans, everyone except you counts as outside your organization.

This option is unavailable for artifacts that connect to other websites, and for artifacts with an uploaded file that's still being checked or failed the check. Those artifacts can't be shared by email invitation either.

**Use organization access (Team and Enterprise) for colleagues.** Only people signed in to your organization can open the artifact.

**Use email invitations (beta on Pro, Max, Ultra, Team, and Enterprise) for named people.** Invitees must sign in to Claude. The cap is 50 outside people per artifact, counting pending and accepted invitations together. Unaccepted invitations lapse after 30 days, accepted ones never expire, and the emails arrive in English.